**Appearance** is the Claude Console tab where the developer of a Linked billing (beta) OAuth app types in a homepage and confirms it with **Save changes**. The app's logo behaves differently, saving the moment it is uploaded. It must be square, in PNG or JPEG format, between 256 and 2,048 pixels a side, and no larger than 2 MB. An app with no logo is shown to customers by its initials.